**If a subagent crashes, I expect the Workflow tool result to come back with `is_error` true. Mine came back false. Why?**

A crashed subagent isn't treated as a failed workflow. In the Python orchestration mode example for Claude Platform, every subagent call inside `run_workflow` is wrapped like this:

```python
def run_one(prompt: str) -> str:
    try:
        return journaled(prompt, lambda: run_subagent(model, prompt))
    except Exception as error:
        return f"(subagent failed: {type(error).__name__}: {error})"
```

`run_subagent` is the nested agent loop, and `journaled` returns a saved result for a prompt or computes and stores one. Any exception becomes plain text in that agent's slot, and the other agents carry on. Look for the `(subagent failed: ...)` string in the joined output.

`run_workflow` flags an error in a single case: no usable subtasks were provided. It then returns "Workflow error: no usable subtasks were provided." with `is_error` true.